**What `hour: int` leaves unsaid**

The type hint `hour: int` on an MCP tool input tells Claude only that the hour is a whole number. It doesn't say whether hours run from 1 to 12 or from 0 to 23, so 2 p.m. could be sent as 2 or as 14. Describing the input as "The hour." changes nothing, because it repeats the input's name. The description "Start hour on a 24-hour clock (2 p.m. is 14)." states the range and gives an example, leaving Claude only one choice.